**`ZoomVideoSDKErrors`: authentication errors (Zoom Video SDK for Linux)**

`ZoomVideoSDKErrors`, the error enum of the Zoom Video SDK for Linux, places authentication failures in the 1000+ range. The Zoom plugin's API reference in anthropics/knowledge-work-plugins lists five of them, numbered 1001 through 1005. They start with `Auth_Error`, include separate codes for an empty and for a wrong key or secret, and end with `Auth_DoesNot_Support_SDK` and `Auth_Disable_SDK`.

```cpp
// Auth errors (1000+)
ZoomVideoSDKErrors_Auth_Error = 1001,
ZoomVideoSDKErrors_Auth_Empty_Key_or_Secret = 1002,
ZoomVideoSDKErrors_Auth_Wrong_Key_or_Secret = 1003,
ZoomVideoSDKErrors_Auth_DoesNot_Support_SDK = 1004,
ZoomVideoSDKErrors_Auth_Disable_SDK = 1005,
```